Two complaints land on Ravi's desk about his company's remote-interview page. A recruiter plugged in a headset mid-call and it never appeared in the microphone menu, and a candidate's choppy connection gave no warning to anyone.

The Zoom Video SDK for Web has an event for each. `device-change` fires when a device is added or removed, and `network-quality-change` fires when network quality changes. The event-handling guide of the partner-built Zoom plugin, in Anthropic's knowledge-work-plugins repository, refreshes the camera, microphone and speaker lists on the first. For the second, the payload's `type` is `'uplink'` or `'downlink'`, and `level` runs from 0 to 5 (0 is unknown, 1 is bad, 5 is excellent); the example warns at 2 or below.

```javascript
client.on('device-change', () => {
  updateCameraList(stream.getCameraList());
  updateMicList(stream.getMicList());
  updateSpeakerList(stream.getSpeakerList());
});
client.on('network-quality-change', (payload) => {
  const { userId, type, level } = payload;
  if (level <= 2) {
    showNetworkWarning(userId, type);
  }
});
```